The three thread webhooks in Claude Managed Agents (beta) are `session.thread_created`, `session.thread_idled` and `session.thread_terminated`. The first fires when a multiagent thread opens, either because an additional agent called by the session's agent is starting work or because the session's advisor is being consulted. All three also fire for each thread of a workflow run. Those threads terminate when the server archives them, which happens by the end of the run.